# Help desk script: "I want to remove our storage destination"

This script covers customer-owned storage on Google Cloud Storage under Enterprise Frontier Safeguards, which is in beta. "Storage destination" is the Claude Console's term for Anthropic's record of a bucket. The Admin API calls it External Storage.

**Ask: what does the row show in the Console?**
For **Needs setup** or **Ready**, direct the requester to **Storage destinations**, where the row's menu offers **Delete**. Tell them the bucket and Anthropic's grants will still be in their project afterward.

**Ask: why remove it?**
If **Test setup** said another organization has used the bucket, deletion is the first step of a restart. They then go through the create-and-test steps again with a new bucket name and a new empty folder. The earlier bucket, key and roles are left where they are.

**Ask: did an Admin API delete fail?**
The API deletes only a record that no workspace has ever used. Have them read out `error.details.error_code`.

| They read | Say |
| --- | --- |
| `external_storage_in_workspace_policy` | "Your organization's policy lists this bucket. Remove it from the policy in the Claude Console, then repeat the delete." |
| `external_storage_in_use` | "A workspace has used this bucket. Please contact your Anthropic account team." |

**Likely follow-up: "What if I detach every workspace first?"**
Detaching doesn't restore eligibility. After a workspace has used the bucket, the record keeps the status `active` or `draining` beyond the final detach, and only `pending_configuration` or `available` records can be deleted.